# Briefing: Business Questions and the Alteryx Plugin for Claude

**Which skill handles business data questions?**
Within the Alteryx plugin for Claude, that job belongs to `alteryx-insights`. It is one of three skills in the plugin. The other two are `alteryx-asset-discovery` and `alteryx-designer`.

**What does the skill rely on?**
The plugin's marketplace listing says that `alteryx-insights` uses the Alteryx One Insights toolset. Alteryx Auto Insights is what powers that toolset.

**What kinds of analysis is it meant for?**
The listing names these, among others:

- totals
- trends
- changes between periods
- goal variance
- correlations

A question about how this quarter's figure differs from last quarter's would count as a change between periods. Asking how far a result sits from its target would be a goal variance question, and asking whether two measures move together would be a correlation question.

**What connections come with the plugin?**
Besides its three skills, the plugin includes a pair of connections. "Alteryx" is the one that connects to us1.alteryxcloud.com. "Alteryx Local" is the one that runs on the user's computer. The names are similar, so the location is the detail that tells them apart: one is listed with a web address and the other with the user's own machine.